What happens when a memory is renamed to a path that another memory already uses? In a Claude Managed Agents memory store (public beta, a persistent set of text files), the API answers `409` with `memory_path_conflict_error`, exactly as it does when `memories.create` hits an occupied path. When the destination is free, the memory takes the new path. Renames in the Python SDK go through `client.beta.memory_stores.memories.update`, by passing the memory's ID and the new `path`:

```python
client.beta.memory_stores.memories.update(
    mem.id, memory_store_id=store.id, path="/notes/formatting.md"
)
```